**Q: We're about to upgrade to Claude Team. I've got public links to chat artifacts I published earlier, and I assume they'll all die since Team has no "Publish" button. Should I warn people?**

No warning is needed. If you published a Claude chat artifact before upgrading to Team, its public link keeps working after the upgrade.

You're right that the controls differ by plan. Legacy artifacts, made in a chat, show "Publish" on Free, Pro, Max, and Ultra plans and "Share & copy link" on Team and Enterprise plans, where the link opens only for users in your organization. That difference doesn't break public links you created before moving to Team.